**Coloring the top bar of a separate session window**

A Code tab session that you open in its own Claude Desktop window has a title bar that a Claude Code colors mod can tint. Check the app version first: v19.28495.1 or newer is needed, and v19.56994.1 or newer if you use a third-party provider. The tint isn't one of the gray anchors passed into `makeColors`; it is added to the colors that the function returns, once for light mode and once for dark mode, as a six-digit hex value such as `'#1d5fd1'`. The name of that color is `bg-title-bar`.